A comic-book publisher's lettering pipeline runs agents on Kubernetes, and a sync tool automatically keeps the cluster matched to a repository. The engineer adding an outbound proxy needs its image in the registry and a cluster that stays as she leaves it.

For self-hosted Claude Managed Agents, the proxy is the egress gateway, `cma-egress`. Before installing it, she turns off automated sync in Argo CD or whichever similar tool manages the deployment. Left on, it can undo her changes and restart what she stops.

Next, from the top directory of the installed release's archive, she builds and pushes the image with the `REGISTRY`, `TAG` and `PLATFORM` variables of the existing deployment:

```bash
docker buildx build --platform "$PLATFORM" -f kubernetes/egress/Dockerfile -t "$REGISTRY/cma-egress:$TAG" --push .
```

Sync stays off until two things hold: everything runs again, and the tool's source matches what she deployed.